**The OpenTelemetry SDK: a conditional install for Anthropic SDK tracing**

The OpenTelemetry SDK is a dependency that some, but not all, applications add while setting up tracing for the Anthropic SDK. An application that uses it already skips the install. An application that doesn't use it yet installs it together with a console exporter, an exporter that prints spans. That printout makes it possible to see spans before an observability platform is connected.